Analysts using a spreadsheet-cleanup agent complain that they must say "yes, do it" after nearly every request. The developer cannot retrain them to phrase commands precisely and wants the agent to lean toward acting.

Claude's latest models, such as Claude Opus 5.6, follow instructions precisely and sometimes suggest changes when implementation was intended. A block in the system prompt of the Claude API request shifts that default:

```text
<default_to_action>
By default, implement changes rather than only suggesting them. If the user's intent is
unclear, infer the most useful likely action and proceed, using tools to discover any
missing details instead of guessing. Try to infer the user's intent about whether a tool
call (e.g., file edit or read) is intended or not, and act accordingly.
</default_to_action>
```

Besides asking for implementation, the block tells Claude to look up missing details with its tools and to judge whether a file read or edit is wanted. An unclear remark about messy dates then points Claude toward the most useful likely fix.